# Annotated listing: where a Java call to Claude on Bedrock chooses its routing

The program below uses Anthropic's Java SDK to send one message to Claude Opus 4.6 on Amazon Bedrock's `bedrock-runtime` endpoint.

```java
import com.anthropic.bedrock.backends.BedrockBackend;
import com.anthropic.client.AnthropicClient;
import com.anthropic.client.okhttp.AnthropicOkHttpClient;
import com.anthropic.models.messages.MessageCreateParams;

void main() {
    AnthropicClient client = AnthropicOkHttpClient.builder()
        .backend(BedrockBackend.fromEnv())                       // (1)
        .build();

    var message = client.messages().create(
        MessageCreateParams.builder()
            .model("global.anthropic.claude-opus-4-6-v1")        // (2)
            .maxTokens(256)
            .addUserMessage("Hello, world")
            .build());
}
```

**(1) The backend.** `BedrockBackend.fromEnv()` points the client at Bedrock and relies on the default AWS credential provider chain.

**(2) The model ID.** The `global.` prefix is what selects the global endpoint. Naming a region elsewhere does not undo it. In the Python SDK, `AnthropicBedrock(aws_region="us-west-2")` combined with the same `global.` model ID still uses the global endpoint.

Anthropic recommends the global endpoint. It sends each request dynamically to a region that has capacity available, which gives maximum availability and uptime, and it costs no premium. Since the routing is dynamic, it is best suited to applications whose data residency is flexible.

The alternative is a regional endpoint, also called CRIS, which guarantees routing through specific geographic regions. Regional endpoints are required when an application has data residency or compliance requirements. They cost 10 percent more than global endpoints on Claude 4.5 and later models outside AWS GovCloud, so a regional call to Claude Opus 4.6 outside GovCloud pays that premium.

**Version warning.** Models numbered 4.6 or lower don't support API version `2026-10-21` on Bedrock, and the latest SDK sends that version by default, which can produce a 400 error. Keep this program's SDK pinned to a release from before that default.